**Q: I'm poking around the Zoom plugin for Claude and want a list of Zoom's Marketplace endpoints. Does it have one, and where does the list come from?**

It does. The Zoom plugin, in the `partner-built` folder of Anthropic's knowledge-work-plugins GitHub repository, includes `skills/rest-api/references/marketplace-apps.md`, an endpoint inventory for the Zoom Marketplace API. The file mirrors the official Zoom API Hub OpenAPI document for Marketplace, published at https://developers.zoom.us/api-hub/marketplace/methods/endpoints.json, and its methods and paths are generated from that document's `paths` object. The base URL for the endpoints is `https://api.zoom.us/v2`, so the listed path `/marketplace/apps` is reached at `https://api.zoom.us/v2/marketplace/apps`. Authentication details are kept in a separate file, `authentication.md`.